An email assistant that summarizes threads may get back more text from Claude Haiku 5.5 than its users care to read. The remedy sits in the prompt itself: describe the length you prefer, and let that wording steer the model toward briefer replies. Shaping a prompt to guide output this way is called prompt engineering, and it is Anthropic's recommended approach when a developer wants shorter responses from Claude.